`tsc --noEmit` is the command that the claude-automation-recommender skill (claude-code-setup plugin) recommends running from a Claude Code PostToolUse hook when a project contains `tsconfig.json`, so that TypeScript type errors are caught immediately. Python has a parallel entry for mypy/pyright. When the skill finds `mypy.ini`, `pyrightconfig.json` or a `pyproject.toml` with mypy, it recommends a PostToolUse type-checking hook.